**Q: Do I need project, workspace ID and location all configured before `ant` switches to Claude Models on Google Cloud (Anthropic managed)?**

One is enough to trigger the switch. The `ant` CLI uses these settings when any of the three is set, whether through a `--google-cloud-*` flag or an `ANTHROPIC_GOOGLE_CLOUD_*` variable. It then obtains its credential from Google Application Default Credentials.

Rank matters as well. The Google Cloud settings come after the Workload Identity Federation environment variables (`ANTHROPIC_FEDERATION_RULE_ID`, `ANTHROPIC_ORGANIZATION_ID` and an identity token) and before the active profile. A complete set of federation variables therefore beats them, while a single leftover `ANTHROPIC_GOOGLE_CLOUD_*` variable puts them ahead of your active profile.